**Q: I believe picking Full Protocol in the clinical-trial-protocol skill always begins again at Step 0, even if I ran part of it earlier. True?**

No, it depends on what has been saved. In the clinical-trial-protocol skill from the anthropics/healthcare GitHub repository, Full Protocol Mode is option 2 and covers Steps 0-5. The skill tells Claude to check first for existing waypoints, which are the progress files kept in the `waypoints/` directory. If they exist, Claude resumes from the last completed step. Only when no waypoints exist does it start from Step 0. From either starting point, Claude is to execute the steps sequentially until the workflow is complete.